Returning to a known-good state can mean undoing code changes, resetting the conversation state, or doing both, and the two can be restored independently. Pressing Esc+Esc or typing `/rewind` invokes the rewind feature that performs this rollback. It works because the state is captured before every edit, in what Anthropic's guide "Zero Trust for AI Agents" calls checkpoints when it discusses safeguarding agent memory.